**Can I run the script that registers my MCP tools on the same box as the worker?**

Run it wherever you create agents instead. For Claude Managed Agents (beta), the Python declaration script authenticates with your Claude API key (`ANTHROPIC_API_KEY`), which stays off the worker host. It lists the MCP server's tools and creates the agent with them as custom tools:

```python
import asyncio
from typing import Any, cast
from anthropic import AsyncAnthropic
from mcp import ClientSession
from mcp.client.streamable_http import streamable_http_client

MCP_SERVER_URL = "http://mcp.internal.example.com:8000/mcp"


async def main() -> None:
    async with (
        streamable_http_client(MCP_SERVER_URL) as (read, write, _),
        ClientSession(read, write) as mcp_session,
        AsyncAnthropic() as client,
    ):
        await mcp_session.initialize()
        listed = await mcp_session.list_tools()
        custom_tools = [
            {
                "type": "custom",
                "name": tool.name,
                "description": tool.description or tool.name,
                "input_schema": cast(Any, tool.inputSchema),
            }
            for tool in listed.tools
        ]
        agent = await client.beta.agents.create(
            name="Internal tools agent",
            model="claude-opus-5-6",
            tools=[
                {
                    "type": "agent_toolset_20260401",
                    "configs": [
                        {"name": "web_search", "enabled": False},
                        {"name": "web_fetch", "enabled": False},
                    ],
                },
                *custom_tools,
            ],
        )
        print(agent.id)


asyncio.run(main())
```

These declarations set no `permission_policy`. Add one per tool, because custom tools default to `always_allow`.